Leaving the **Allow MCP servers** checkbox unchecked is the recommended setting even when a Claude Managed Agents environment blocks a server reached through an MCP tunnel (Claude Platform research preview). The fix is to permit that server's host, taken from the **Resolves to** line, for example `wiki.abcd1234.tunnel.anthropic.com`. When the Claude Console warns below **Environment**, **Edit environment** opens the environment in another browser tab. Enter the host in **Allowed hosts** under **Networking**, click **Save**, and return to the dialog box. An environment that triggers no warning needs no edit.